Dev is writing a Linux bot that plays generated speech into a video session and also uses the command channel. He guessed both include lines from the naming pattern of the other feature files, ending each in `_helper_interface.h`, and neither name matches a file he can find.

His guess fails because these two headers of the Zoom Video SDK for Linux are exceptions. They live in the `helpers/` folder with the rest but do not carry the `_helper_interface.h` suffix. The Zoom plugin in Anthropic's knowledge-work-plugins repository lists them among the essential headers as:

```cpp
#include "helpers/zoom_video_sdk_cmd_channel_interface.h"
#include "helpers/zoom_video_sdk_audio_send_rawdata_interface.h"
```

The first, `zoom_video_sdk_cmd_channel_interface.h`, is for the command channel, with "command" shortened to `cmd`. The second, `zoom_video_sdk_audio_send_rawdata_interface.h`, is for sending raw audio data, with `rawdata` written as one word. Both end in plain `_interface.h`.